The settings screen of Kwame's writing app has a dropdown of Claude models, filled from an array that he edits by hand. He wants the app to ask the API for the choices, and to look up the one that a user saved earlier.

The Anthropic TypeScript SDK exposes this through `client.models`, a resource on the SDK's `client` object with two methods. `list` calls GET /v1/models and returns a `ModelInfosPage`, which can replace the hand-kept array. `retrieve` takes a model ID as first argument, calls GET /v1/models/{model_id} and returns a single `ModelInfo`, which suits the saved choice.

```ts
client.models.list({ ...params })              // GET /v1/models -> ModelInfosPage
client.models.retrieve(modelID, { ...params }) // GET /v1/models/{model_id} -> ModelInfo
```

Both are GET requests, and both accept an object of parameters.